# Warn Versus Block in Hookify Rules

Rules in Anthropic's hookify plugin are markdown files whose frontmatter includes an `action` field with two possible values.

| | `warn` | `block` |
|---|---|---|
| Effect | Shows a warning, allows the operation | Prevents the operation from executing (PreToolUse) or stops the session (Stop events) |
| Default | Yes, applies when `action` is omitted | No |
| Use advised by the hookify README | Informational warnings | Dangerous operations |

Two example rules from the README show the contrast. The first blocks:

```markdown
---
name: block-destructive-ops
enabled: true
event: bash
pattern: rm\s+-rf|dd\s+if=|mkfs|format
action: block
---

🛑 **Destructive operation detected!**
```

Under this rule, Claude is not allowed to execute a command that matches the pattern. The second only warns:

```markdown
---
name: warn-debug-code
enabled: true
event: file
pattern: console\.log\(|debugger;|print\(
action: warn
---

🐛 **Debug code detected**

Remember to remove debugging statements before committing.
```

Here Claude sees the reminder and can still go ahead with the edit.

The rules also differ in `event`, the field that says what activity triggers a check. `block-destructive-ops` uses `bash`, which watches Bash tool commands, while `warn-debug-code` uses `file`, which watches the Edit, Write and MultiEdit tools. Hookify offers three more event types: `stop`, triggered when Claude wants to stop and meant for completion checks; `prompt`, triggered when the user submits a prompt; and `all`, triggered on all events.